A boutique advisory firm asks for two profiles of the same company in one session, one for its research desk and one for its deal team. The partner expects net debt to be identical on both.

The S&P Global tear-sheet skill in Anthropic's anthropics/financial-services repository has two Data Integrity Rules for this. Rule 5 tells Claude to prefer fields the S&P Global tools return already computed, such as net debt, EBITDA or FCF (free cash flow), and to use them directly. Manual computation is only for fields the tools don't return, which reduces discrepancies.

Rule 6 covers multiple tear sheets for one company. Net debt, revenue, EBITDA, margins and growth rates must match exactly across outputs. Claude is told to reuse the same retrieved values rather than re-query or re-compute independently for each report.